**Q: I thought streaming plus tools in the Anthropic TypeScript SDK meant I had to use the tool runner. Can I write the agent loop myself and still stream?**

You can. The tool runner with `stream: true` is one option, but an agentic loop (repeated Claude API calls in which Claude requests tools and your code runs them) can also be written manually with streaming. The pattern combines `stream()` and `finalMessage()` with a tool-use loop.

On each turn, call `client.messages.stream()` and display text as it arrives, for instance through `stream.on("text", ...)`. Then `await stream.finalMessage()` to obtain the complete `Anthropic.Message` for that turn. Your loop examines that full message, including its `stop_reason` and any `tool_use` blocks, to decide whether to run tools and go around again.